The `/pre-meeting` skill in Anthropic's Claude for Financial Advisors plugin sets a strict rule for figures from MoneyGuide, its example planning platform: Claude quotes each one exactly as MoneyGuide returns it. The reason the skill gives is that the output is prose and already rounded. Claude is therefore told never to recompute, re-derive or re-round a figure, and never to fill a gap with a number of its own when it writes the client review prep document.